At a furniture retailer, a customer support agent gets a message from a buyer whose order has not arrived. The agent needs to find that order, see where the parcel is, and learn whether something went wrong along the way.

With the AfterShip Post-Purchase plugin for Claude, the agent can do this by chatting once the company's AfterShip data is connected. The plugin lets users search shipments, look up specific orders, review delivery status and tracking timelines, and spot exceptions. The agent could name the order in the conversation, ask for its current delivery status, and then read the tracking timeline to see the sequence of events. A broader question, such as which shipments show exceptions, works the same way, because searching shipments and spotting exceptions are both covered by the plugin's chat capabilities.